# Troubleshooting: `content_scan.status` is `errored`

**Applies to:** plugin versions read through the Claude Platform Plugins API.

**Symptom:** the version's content scan, reported in its `content_scan` object, has `status` `errored` and no `assessment`.

**First check:** confirm `status` before using `reason`. On an errored scan, `reason` says why the scan itself went wrong. It is not a concern found in your files.

**`scan_invalid_archive`.** The scan refused the version's archive or could not process it, so it never examined what the files say. A repeat scan will not help. Fix the archive by changing the files, then store a new version. Known causes include very repetitive content and two paths that differ only in letter case, such as `Read.md` and `read.md`.

**`scan_did_not_finish`.** Either the scan stopped short or its result is no longer available. Get a new scan. The API has no request for one; for an organization-owned plugin in a `manual` marketplace, upload the same files as a new version, or retry in claude.ai if a retry is offered.

**`scan_unavailable`.** Either the scan could not run or its result cannot be had at the moment. Check which before any other action, starting by reading the version again after a few minutes.

**`null`.** A compliance configuration prevented the scan; customer-managed encryption keys and zero data retention are examples. No new scan can run while the configuration stays in place. Store a new version, which is not scanned and reads `content_scan: null`. Get a new scan once the configuration is gone.

**When to escalate:** if the same files are scanned again and end `errored` with the same `reason`, stop uploading them and contact support.